Palo Alto Networks reported that, using Claude Opus, it completed the equivalent of a year's worth of penetration testing effort in under three weeks. The result came from the company's internal testing. Anthropic listed it among early partner results in its May 21, 2026 article "How our partners are putting Opus to work for cybersecurity", which also describes the company's Unit 42 Frontier AI Defense service.